**Are async tools ZDR eligible?**

*Does marking a tool call as running on the Claude Messages API cause anything to be stored? And does it change if the conversation is on a message thread?*

Async tools, which let your application answer a slow call at once and send the output later, are eligible for zero data retention (ZDR). Restrictions apply to Covered Models. When you aren't using a message thread, the feature adds no storage of its own.

A message thread changes the picture. Message threads aren't ZDR eligible, and the thread's own retention governs the entire conversation. Running calls are part of that conversation, so they fall under the thread's retention as well.